Marisol administers desktops for an engineering consultancy that routes Claude Desktop through a self-hosted LiteLLM proxy. Long requests sometimes go quiet on the model side: the connection stays open and only heartbeat messages come through while users wait for text. She wants to control how patient the app is in that state.

Claude Desktop on third-party (3P), the deployment that uses your own inference provider, has a configuration key for this. `inferenceStreamIdleTimeoutSec`, labeled **Stream idle timeout**, sets the extra seconds to wait for model output on a streaming response that is sending only keep-alive pings. It takes an integer from 300 to 1,800, defaults to 300, and exists since version 1.44121.1. The key works with the gateway provider only, so it fits Marisol's LiteLLM setup. She sets a higher value on one test device, then exports the configuration for her fleet.